**Q: My agent fills up a lot of its context on most runs and the quality has been slipping. Is context the culprit, and does that force me into multiple agents?**

It may be the culprit. Anthropic's January 23, 2026 article "Building multi-agent systems: When and how to use them" says that if an agent routinely uses large amounts of context and its performance is degrading, context pressure may be the bottleneck. Approaching context limits is one of the article's three signals that a single agent has been outgrown.

The article attaches a caveat. Recent advances in context management, with compaction as its example, are reducing this limitation by allowing single agents to maintain effective memory across much longer horizons.